**Q: What's the checklist for `storage_not_approved` or `human_review_exemption_not_approved`? We run Claude for our customers with EFS on.**

These 400 approval errors, along with `access_transparency_not_approved`, can occur in a workspace with Enterprise Frontier Safeguards (EFS) on. Check four things:

1. **The ID:** confirm that the request carries an approved user profile ID.
2. **The sender:** don't send your own requests through that workspace.
3. **The features:** if `storage` or `human_review_exemption` is still `inactive` after a few minutes, troubleshoot the inactive feature. One cause is having marked the customer as eligible while you had only the zero data retention terms.
4. **Lingering refusals:** if both features are `active` and refusals continue a few minutes later, ask your Anthropic account team.

Some requests from unapproved user profiles might not be refused, so don't use the error to find those profiles.